Messages API support for Claude's web fetch tool spans every platform listed for the tool, with all models on each. The list covers the Claude API, Claude Platform on AWS, Claude Models on Google Cloud (Anthropic managed), Microsoft Foundry hosted on Anthropic, and Microsoft Foundry hosted on Azure. One exception concerns versions: Azure-hosted Foundry deployments work only with `web_fetch_20250910`, which has no dynamic filtering, response inclusion or cache bypass.